Logging and progress notifications are a feature of the Model Context Protocol (MCP) that lets an MCP server send real-time feedback while a long-running tool operation is still in progress. Through them, users can see progress bars, status messages and detailed logs that show what is happening behind the scenes. The notifications are simple to implement and optional. The server emits them, and the client application decides how to show them to the user.